**Q: Can't I just put Redis behind my MCP servers so that elicitation works across instances? It seems cheap enough.**

It works, but MCP proposal SEP-2322 (created 2026-02-03) disagrees about the cost. A persistent store shared by all instances, such as PostgreSQL, Redis or DynamoDB, lets the instance that receives an elicitation response (the answer to a question the server asked mid-call) match it with the original tool call running on another instance. The proposal calls that layer extremely expensive, especially for ephemeral tools, meaning tools that accumulate no server-side state. A weather tool, for example, may have no such storage to begin with. SEP-2322 is Final and kept as a historical record; the current MCP specification is authoritative.